Luis, an electrical contractor, hears from a supplier that a local warehouse operator is "expanding." Before he opens a sales call with that line, he wants to be sure it won't embarrass him.

The lead-finder skill in Anthropic's Small Business plugin requires every signal, meaning evidence that something is happening at a prospect right now, to have a date and a source. Its scoring guide draws the contrast directly: "Expanding" is a rumor, while "Filed a permit for a second location on Mar 14, county records" is a reason to call this week. The tip Luis heard has neither a date nor a record behind it, so it does not yet meet the requirement.

The skill also tells Claude never to invent a signal. Its reason is that a list with fabricated triggers destroys the owner's credibility on the first call, and the owner will never trust the skill again.